**Get Eligibility List on Google Cloud (Anthropic managed)**

Get Eligibility List, the beta endpoint that reads one eligibility list version for platforms approved by Anthropic, is called on Google Cloud (Anthropic managed) at `claude.googleapis.com`. The URL contains the Google Cloud project and `locations/global/claudeOrganization/invoke` before the endpoint's path, and the Bearer token comes from `gcloud`.

```bash
curl https://claude.googleapis.com/v1/projects/$ANTHROPIC_GOOGLE_CLOUD_PROJECT/locations/global/claudeOrganization/invoke/v1/user_profiles/eligibility_lists/$ELIGIBILITY_LIST_ID \
    -H 'anthropic-version: 2026-10-21' \
    -H 'anthropic-beta: platform-efs-attestation-2026-11-05' \
    -H "Authorization: Bearer $(gcloud auth application-default print-access-token)"
```